EKS Pod Identity and IAM roles for service accounts (IRSA) are the two ways to give the pod of Claude Code's self-hosted Agent Proxy its own IAM role in Kubernetes. Assign that role before you add an `identity: aws_credentials` entry, the secrets file entry that has the proxy sign sessions' requests as its AWS identity. If the pod has neither a role nor other AWS credentials of its own, and it can reach instance metadata, the proxy uses the node's role.